**Carving one host out of the session agent's allow list**

To let a subagent use everything the session's agent permits except one host, there is no need to repeat the allow list. If the session's agent allows `example.com` for `web_search`, a listed agent can block `blog.example.com` and continue to search the rest of `example.com`. It gains nothing outside that domain, because the session agent's `allowed_domains` still binds it. Any blocks from other agents that apply to the thread are added on top. The field for this in Claude Managed Agents (beta) multiagent sessions is `blocked_domains` on the listed agent.